**Q: Need a cash forecast for the next few months. Can Claude build one from my books?**

It can, with the `cash-flow-snapshot` skill in the Small Business plugin for Claude. The skill reads your cash, invoices, bills and incoming settlements, then builds a 30/60/90-day forecast and flags the weeks when money will be tight.

Its default tools are Gusto, Intuit QuickBooks, MYOB, NetSuite, PayPal, Ramp, Shopify, Square, Stripe, Xero and Zoho Books. If you use a different accounting tool or payment processor, you can point the skill at it when you customize the plugin. A Pro, Max, Ultra, Team, or Enterprise plan is required.